**Context editing and compaction compared**

Context editing and compaction are two server-side ways to manage a growing conversation on the Claude API, both configured in the beta `context_management.edits` array. Context editing drops content once it is stale, such as a tool result whose insights the agent has already extracted. Compaction does a different job: it compresses content that is still relevant but too bulky to keep verbatim, shrinking the whole conversation once it gets too long.